**Q: Our parser reads `enforcement_action` on each Claude API review case, but it never shows a warning or a ban. Is that a bug?**

No. That field can't show them. On cases from the beta List Review Cases endpoint (`GET /v1/compliance/review/cases`), the singular `enforcement_action` is deprecated. It holds either the case's refusal, `{"type": "refusal"}`, or null when no refusal applied, and it never has another type.

Switch to the plural `enforcement_actions`, an array that lists refusals and also warnings (`warning_letter`) and bans (`organization_banned`). A response can contain both fields:

```json
"enforcement_action": { "type": "refusal" },
"enforcement_actions": [
  { "type": "refusal" }
]
```

A null in the singular field only tells you that no refusal applied, so it says nothing about warnings or bans.